`programs`, in the response of the Claude API's beta Create User Profile endpoint, reports standing in Anthropic programs. `cyber` covers the Cyber Verification Program, with `requirements`, `status` and `tiers` keyed `a`, `b` and `c`. `efs` covers Enterprise Frontier Safeguards and is `null` in Anthropic's example. That example pairs an `active` status with three inactive tiers, so the status alone does not prove that a tier is active. The object is present when the request sends no user-profiles beta header.

```json
"programs": {
  "cyber": {
    "requirements": null,
    "status": "active",
    "tiers": {
      "a": {"status": "inactive"},
      "b": {"status": "inactive"},
      "c": {"status": "inactive"}
    }
  },
  "efs": null
}
```